**Is an attachment a frozen snapshot?**

*I attached a file to a chat in Claude Desktop on third-party (3P), then kept editing the original. I assumed Claude works from a copy taken at attach time, so my later edits stay out of it. Correct?*

Not reliably. A Chat conversation keeps attached files in the `uploads/` folder of its working directory, and what goes there is either a copy or a hard link. A hard link is a second name for the same data on disk. The app hard-links attachments where the filesystem allows it, so edits that you make to the original file while the conversation is open can be visible to the conversation. Don't count on the attachment staying as it was when you added it.